# A Guide to Citing Results from the PayPal Case Study

The Claude customer case study on PayPal, "Scaling AI for over 12K employees," states some results as numbers and others in words only. Anyone citing it should keep each claim at the precision it was given. Four claims show the range.

**1. A stated time range: AMOS.** AMOS is PayPal's Account Management Operating System, an analytics platform built on Claude. The case study reported that it brought report prep time down to 5–10 minutes, and that range can be cited exactly. AMOS also surfaced weekly merchant growth signals, of which "some" had gone undetected before, so a citation should not say that all were new. The reported benefit was more time for account managers to spend with merchants.

**2. A relative claim: review time.** For merchant underwriting, compliance review, and deal cycles, the case study said Claude increased review efficiency and brought together data formerly split among multiple siloed tools. Reviews once measured in hours took "a fraction of the time." No percentage accompanies that phrase.

**3. A directional claim: product analysis.** PayPal's product team built a custom MCP server to handle data queries and retrieval, which reduced its reliance on engineering and data analysts. The reliance was described as reduced, not eliminated. Teams in the product organization could also carry out product analysis and create dashboards on a self-serve basis through Claude.

**4. A standing without a rank: Claude Code.** On PayPal's technology team, Claude Code was among the most-used AI tools. The case study gave neither a position nor a user count for it.